Compaction on demand, compaction at a token threshold and a self-built summarizer are three ways to replace the older turns of a Claude conversation with a summary. They assign the timing differently:

- Compaction on demand (beta): the developer starts it by sending a request.
- Compaction at a token threshold (beta): the Claude API starts it when input tokens reach the trigger that the developer set.
- Self-built summarizer: the developer decides, in the application's own code.